Better results from Claude Code follow from giving it more to work with. Supplying context about the project and structure for the task makes Claude more effective at helping you build and maintain software. Because the output improves as you invest more context and structure up front, the recommended way to think of Claude Code is as an effort multiplier.